Try the request, catch the failure, fall back: that familiar approach to feature detection is the wrong one when adding an operator instruction partway through a Claude API conversation. The decision should rest on values the application already knows, namely the model ID and the platform. A supporting model alone is not enough, since support varies by platform too. The feature being checked is the mid-conversation system message, a `role: "system"` entry appended to `messages[]`.